# Design note: routing Claude API traces through our OpenTelemetry Collector

**Goal.** We want traces of our Messages API requests and Managed Agents sessions in our observability platform. The Claude API can produce an OpenTelemetry span per model request and per tool use that it runs, so the applications need no code changes. The work is one destination, meaning the setting that gives the API our OTLP endpoint and authentication details, plus some networking.

**Platform and ownership.** We run on Claude Models on Google Cloud (Anthropic managed). The person who creates the destination needs the IAM role `roles/claude.admin`, which covers opening the Console and adding or changing destinations. Engineers with `roles/claude.user` can view destinations with the API. A team on Claude Platform on AWS would instead enter the Console by signing in through the AWS Console.

**Network path.** The receiving endpoint has to speak OTLP/HTTP, accept protobuf encoding, and be served over HTTPS on port 443. Our Collector's OTLP/HTTP receiver is on its default port, 4318. The options are to reconfigure the receiver for HTTPS on 443 or to add a load balancer or reverse proxy. We chose the reverse proxy.

**Span size.** We plan to set **Span content** to **Full content**, which exposes the optional **Maximum content size in MB** field under **Advanced** in the **Traces** section. The Console prefills it from the selected **Provider**. We will adjust it to what our platform accepts, since an empty field means the API sends as much as it allows.

**Retention facts.** The export is eligible for zero data retention (ZDR), with restrictions for Covered Models, and spans match the ZDR eligibility of the feature producing them. HIPAA organizations can export metadata. SDK spans go straight from our environment to our exporter.